Breaking a hand-written helper, adapter, credential type or platform client in the official C# SDK for the Claude API will not be caught automatically, so the pull request's author must flag it. The CI check for breaks works by compiling `main`'s generated `Services` and `Models` tests against the branch, which limits it to generated API. A failure that also appears, identically, on the base branch alone reflects existing drift waiting for a release. In anthropics/anthropic-sdk-csharp that check is `./scripts/detect-breaking-changes`.